The lifecycle rules that the setup file puts on an Enterprise Frontier Safeguards customer-owned Amazon S3 bucket (beta) include four cleanup rules:

* Old versions under `slab/` and `media/` are deleted after 3 days.
* Incomplete multipart uploads are stopped after 7 days.
* Inventory reports expire after 14 days.
* Leftover delete markers are removed.